Three requests landed on an engineering manager's desk in one week. A new hire asked whether the automated review was any good on their codebase. An on-call engineer asked why a date-handling bug had slipped past it. A staff engineer wanted to rewrite the review rules without making things worse.

All three fit `/eval-builder` in Claude Code:

* **Evaluating `/code-review` on your own code:** it shows which past bugs the review catches and where it has gaps.
* **A bug got through review:** it helps find out why `/code-review` missed the bug and close the gap with a `REVIEW.md` rule.
* **Changing the root `REVIEW.md`:** it checks that the change helps before you merge it.

Each person starts by running `/eval-builder` at the repository root. The command is in public beta, for Claude subscriptions on Claude Code v2.1.346 or later.